How many tokens a full baseline of the single-agent-loop-kit support-desk eval will use can be guessed in advance, though only roughly and deliberately so; much closer estimates arrive later, taken from the finished baseline. The early guess is a range plus a likely figure that treats three of the nineteen tasks, the ones that read a device log, as equal in weight to task `t09`. It is produced from the probe runs by `estimate.py`:

```bash
python3 ../../skill/scripts/estimate.py .claude/hillclimb/support-desk probe --tasks 19 --reps 2 --heavy 3
```